**Bedrock Mantle connection fields**

The connection fields for the Bedrock Mantle provider in Claude Desktop on 3P (Claude Desktop on third-party inference) sit in the credentials card of the in-app configuration window:

- **Credential kind** is either **Static API key** or **Helper script**, the latter for a credential helper (an executable that prints the token at runtime).
- **AWS region** takes a region such as `us-east-1`.
- **AWS bearer token** takes the Mantle bearer token when **Credential kind** is **Static API key**.
- **Bedrock base URL** is optional.